**Learning AI by competing on real problems**

Teams that compete to solve real problems with AI learn organically and grow more enthusiastic, Anthropic argues. That is its case for hackathons, which it credits with a kind of energy and experimentation that top-down training never reaches. Hackathons are the form of experiential learning recommended in Step 3, "Scale impact," of Anthropic's Enterprise AI Transformation Guide for Life Sciences.